The team behind a warehouse scheduling tool wants a fresh set of credentials for a customer who is already connected. They send the customer's admin through the approval page again, the admin agrees, and the final step fails with `invalid_grant`.

This is expected behavior in Linked billing, the Claude API beta feature that bills requests to a customer's Claude organization through a connection to one of your user profiles. The customer's connection has the scopes `billing:attribution offline_access`. When the customer approves those same scopes again, the code exchange returns `invalid_grant`, and the connection stays as it was.

To get new OAuth tokens, unlink the customer and have them link again. A connection with `billing:attribution` alone differs: approving that scope again returns the same connection ID and a new access token.